**`Button` in a Claude Code mod**

`Button` is a pressable element that a Claude Code mod, a plugin with hook code, can draw from its `ui.render` hook after getting it from `$.ui.resolve(e)`. Its props include `key`, `label`, `hotkey`, `plain`, `dimColor`, and `onPress`, a callback that runs when the button is pressed. This JavaScript button is labeled "Add one", has the hotkey `a`, and raises a counter:

```javascript
Button({
  key: 'more',
  label: 'Add one',
  hotkey: 'a',
  onPress: async () => {
    count += 1
    $.ui.invalidate('ui.render')
  },
})
```